Professionals in life sciences, finance, education and other regulated industries increasingly find that openness about AI involvement is expected of them or required, and the same trend appears in many other fields. Settled conventions for this disclosure do not exist yet, because the norms are still taking shape. One way to be transparent about using Claude or another AI tool is a written account of AI's role and the author's responsibility, known as an AI diligence statement.